**Keeping a long conversation from being condensed on its own**

Lucía, a data analyst, works through long debugging sessions in Claude Code. As the conversation grows, Claude Code compacts it without being asked, and she would prefer that not happen midway through her work.

The setting she needs is `autoCompactEnabled`. It is a Boolean, allowed in any settings file, and it defaults to `true`. With `true`, Claude Code compacts the conversation automatically when context approaches the auto-compact window, which is how full the context window gets before compaction. With `false`, it doesn't compact automatically:

```json
{
  "autoCompactEnabled": false
}
```

Lucía can skip editing JSON. She runs `/config` and toggles the **Auto-compact** entry, which writes the key to her user settings in `~/.claude/settings.json`. The manual `/compact` command still works afterward, though idle compaction turns off along with auto-compact.